`message_start`, `content_block_start`, `content_block_delta`, `content_block_stop`, `message_delta` and `message_stop` are the six stream event types of Claude API streaming. The three named `message_*` describe the message as a whole: its opening metadata, updates such as `stop_reason` and usage, and its completion. The three named `content_block_*` describe one content block, such as text or tool_use: its beginning, its incremental updates and its end.